**The status messages Claude Opus 4.8 writes during long agent runs aren't right for my app. They're the wrong length and cover the wrong things. How do I change them?**

Tell the model in the prompt exactly what a user-facing progress update should look like, and supply examples. Both the length and the contents can be adjusted this way. A description written for a deployment tool might read:

```text
Keep each progress update to one sentence that names the step just finished and the step coming next.
Example: "Finished the database migration; running the test suite now."
```

Claude Opus 4.8 already provides regular updates throughout long agentic traces, so the job of your prompt is to calibrate their form to your use case.